**`Claude-User` in WebFetch requests**

`Claude-User` is the string that begins the `User-Agent` header sent by WebFetch, the built-in Claude Code tool that retrieves web pages. A site owner can use this prefix to identify WebFetch requests. WebFetch also sets an `Accept` header that prefers Markdown over HTML. Servers that support content negotiation, meaning they choose a response format from the request's headers, can therefore return Markdown directly.